StubHub picked Claude after running A/B tests that compared multiple AI models side by side on key metrics. Timothy Addison, Engineering Org Chief of Staff at StubHub, said in Anthropic's case study: "The decision to choose Claude was entirely data-driven. We tested multiple model providers side by side, and Claude consistently delivered the best results for case resolution rates and customer satisfaction scores." The case study does not name the model versions that were tested.